**If I force a sign-out for an employee through the API, it only affects our company's organization, right? Their personal Claude plan is separate.**

No, the effect is wider. The Claude API's Sign Out User endpoint (`POST /v1/organizations/users/{user_id}/sign_out`, in beta for Claude Enterprise organizations) ends the member's sign-in sessions and removes their trusted devices wherever they use Claude. That includes other organizations they belong to and their individual plans, so the employee will be signed out of a personal plan too.

OAuth tokens are scoped more narrowly. The call ends only those issued to the member for your organization, and OAuth tokens not issued for your organization are left alone. Requests need the header `anthropic-beta: admin-user-sign-out-2026-10-08`.